**Our network can't reach the provider's endpoint that lists models. How do I stop Claude Desktop on 3P from trying to fill the picker itself?**

Turn off `modelDiscoveryEnabled`. This boolean managed-configuration key, available since version 1.8089.0, fills the model picker automatically from your inference provider at launch, and it is on when unset. An unreachable model-list endpoint is the case for switching it off. Doing so makes `inferenceModels`, the key that lists the picker's models, required. Its entries must then be full model IDs, because tier aliases such as `sonnet` depend on discovery. A Bedrock entry, for example, would be the inference-profile ID `us.anthropic.claude-sonnet-5`.